**Ops person here. What can I hook into for observability and request handling on Claude Models on Google Cloud (Anthropic managed), and what's still beta?**

Without a beta label, Claude Models on Google Cloud (Anthropic managed) supports OpenTelemetry (both API tracing and SDK tracing), SDK middleware, data residency, streaming refusals, and classifier refusals. The options under classifier refusals are in beta: client-side fallback, server-side fallback, and fallback credit. Enterprise Frontier Safeguards is also beta, including Enterprise Frontier Safeguards for customer traffic and the Safety Cases API. If you call the Safety Cases API, note that `roles/claude.admin` is the only one of the three predefined IAM roles that allows it. Model support for each feature is in the **Availability** section of its page.